**`chat_cowork_unified_metrics`**

`chat_cowork_unified_metrics` is an optional field on rows of the Claude API's Get Connector Usage endpoint (`GET /v1/organizations/analytics/connectors`; Claude Enterprise plan, `read:analytics` scope). It reports connector use recorded while members had Chat and Cowork unified turned on, which is the mode that puts Cowork's features inside claude.ai chat. The data is split into chat conversations and Cowork sessions. Where Chat and Cowork unified is not available, the field is omitted from the response. In date-range mode, a count is null where it cannot be computed.